**Imports and model for the Wolfram Alpha tool recipe**

*Claude + Wolfram Alpha cookbook, Python. Which imports, which model?*

The setup step of the Claude Cookbook recipe "Using the Wolfram Alpha LLM API as a tool with Claude" (April 3, 2024) looks like this:

```python
import json
import urllib.parse
import requests
from anthropic import Anthropic

client = Anthropic()
MODEL_NAME = "claude-haiku-5-5"
```

Each import has a job later in the recipe. `json` pretty-prints the tool input and result, `urllib.parse` URL-encodes the query, and `requests` makes the HTTP call to Wolfram Alpha. `Anthropic`, from Anthropic's Python SDK, creates the Claude API client with no arguments. The model constant is `claude-haiku-5-5`, and both `client.messages.create` calls in the recipe pass it as `model`.